Before sending a first request with a Skill, check two things. Can the application authenticate, whether against the Claude API directly or against a cloud platform on which Skills are offered? And does the request's `tools` array contain the code execution tool? Those two items make up the prerequisite list for Agent Skills, the feature that adds capabilities to Claude through folders of instructions, scripts, and resources.